`sandbox_egress_restricted`, `cmek_key_disabled` and `cmek_key_network_blocked` are Claude Enterprise Plugins API error codes whose cause lies outside the plugin. `sandbox_egress_restricted` (403) says that the request came from a sandbox in which Claude runs code and whose network access is restricted; send the request from outside the sandbox. The two `cmek_key_` codes (both 400) say that the organization's customer-managed encryption key is unavailable.